**Q: Adverse event that worsens, or comes and goes. How is it recorded under the anthropics/healthcare clinical trial protocol template?**

The customizable example text in section 8.3.4 of that template, an asset of the clinical-trial-protocol skill in Anthropic's anthropics/healthcare GitHub repository, addresses both situations. Changes in an adverse event's severity are documented so that the duration of the event at each level of severity can be assessed. For an adverse event characterized as intermittent, the onset and duration of each episode must be documented. Because this is example text, a protocol can adopt it as written or tailor it to the trial.